Server-side fallback supports ten model IDs across four families. The feature, in beta on the Claude API and on Claude Models on Google Cloud (Anthropic managed), retries a request on another model after a safety classifier refuses it.

- Fable: `claude-fable-5`, `claude-fable-5-1`, `claude-fable-5-2`
- Mythos: `claude-mythos-5-1`, `claude-mythos-5-2`
- Opus: `claude-opus-5`, `claude-opus-5-5`, `claude-opus-5-6`
- Sonnet: `claude-sonnet-5-5`, `claude-sonnet-5-6`